/cold-start-interview is a skill in the Regulatory Legal plugin for Claude Cowork that runs as an interview. It does three things: it builds the user's watchlist, indexes the policy library, and learns the user's materiality threshold, which is the bar for which regulatory changes matter. With those in place, the plugin's regulatory monitor surfaces signal instead of noise.